A Go service on Claude SDK 1.56.0 that set `betas` by hand on Claude Managed Agents memory store calls had one edit to make as of July 2, 2026: remove `managed-agents-2026-04-01` and put the new value in its place, without keeping both. The same applied to Java 2.48.0, Ruby 1.55.0, PHP 0.36.0, C# 12.35.0, Python 0.116.0, TypeScript 0.110.0, and CLI 1.16.0. All eight releases sent that new value, `agent-memory-2026-07-22`, on every memory store call.